So that later analyses reuse the same definitions, business context can be saved a single time. The Claude marketplace plugin offering this is Motley AI, whose listing phrases it as "Save business context once, so later analyses reuse the same definitions." It is one of four capabilities the listing names, next to asking about KPIs and trends, building documents on live data, and curating the semantic layer of shared definitions.